**`total_input_tokens` as a sum of three Claude usage fields**

`total_input_tokens` is the figure to compute when a Claude API request uses prompt caching and its cost or rate limit usage matters:

```text
total_input_tokens = cache_read_input_tokens + cache_creation_input_tokens + input_tokens
```

The last term, `input_tokens`, covers only uncached tokens after the final cache breakpoint, so treating it as the whole input is an error. With a 200k-token document already cached and a 50-token question, the fields read 200,000, 0 and 50 in that order, which add up to 200,050 tokens.